**Compliance officer here. I read it as our firm keeping full responsibility for supervision and recordkeeping when advisors use Claude for Financial Advisors. Is that what Anthropic's disclosure says?**

Yes, the disclosure puts that responsibility on users. It says users "remain solely responsible" for all investment decisions, client communications, supervisory review and recordkeeping, and for compliance with applicable laws, regulations and firm policies. Anthropic states for its part that it does not monitor, supervise or assess the suitability, legality, appropriateness or compliance of actions taken based on the plugin's outputs. The plugin does include a `/compliance` skill that pre-checks client-facing material, but the disclosure says no output constitutes compliance advice.